Elena automates appointment bookings for a dental clinic. A label pointing at the "Confirm" button worked a moment ago, but after the browser moved to the next page the same label no longer identifies anything useful. She wants to understand why.

That label is an element reference. In the Claude platform's beta Messages API, `BetaBrowserRefTarget` identifies an element on the page with two fields:

```json
{"type": "ref", "ref": "ref_7"}
```

The `ref` string, such as "ref_7", comes from a prior `read_page` or `find` result. References have two limits. They are scoped to the tab that produced them, and they become stale after navigation or a major re-render. Elena's reference went stale because the browser navigated. A reference for the new page has to come from a `read_page` or `find` result in that tab.